Aiko builds mobile games on her own and signs in to Claude Code with her Anthropic account. After filing a bug from VS Code, she wonders whether she also has to copy the text somewhere else so that someone actually receives it.

She doesn't. In the Claude Code VS Code extension, when a person submits a problem report while signed in to Anthropic on a first-party connection, as opposed to a third-party provider, Claude Code sends the report to Anthropic. Aiko opens the report with `/bug`, `/feedback`, or **Report a problem** in the menu behind `/`, fills it in, and submits it.

This behavior requires Claude Code v2.1.229 or later. Both conditions matter: on a third-party provider, or without Anthropic credentials, the extension sends nothing.